An identity engineer at a software company has automated how staff are added to Claude, and it ran smoothly for months. This week three new hires were never fully set up, while everyone before them got access with no manual step.

On Claude Enterprise plans, people added through JIT or SCIM provisioning, two methods of adding users to the organization, receive an Enterprise seat automatically. That assignment depends on a seat being free in the organization's allocation. When none is left, provisioning does not complete until an owner buys another seat.

To buy one, an Owner or Primary Owner opens Organization settings > Organization and access, clicks "Manage" under **Total seats**, then "Add or change seats," enters the number, reviews the prorated charge and clicks "Confirm & purchase."